**Q: I bounce between Cursor for coding, Gemini for some research and Claude for writing. My guess is that the Jetpost plugin only bridges Claude and ChatGPT, so it wouldn't cover my setup. Am I right?**

No, the claimed coverage is wider than those two. Jetpost's listing in the Claude marketplace says that it keeps memory and context in sync across Claude, ChatGPT, Grok, OpenClaw, Hermes, Muse, Devin, Gemini and Cursor, along with "the other AI tools you use." Cursor, Gemini and Claude, the three tools in your setup, are all named there. Jetpost itself is described as a shared inbox for a user, their team and their AI.